**`github.com` and `api.github.com` in Claude Code**

`github.com` is where Claude Code clones GitHub-hosted plugin marketplaces and plugins, the official Anthropic marketplace included, over HTTPS or SSH. The variable below makes Claude Code clone GitHub `owner/repo` sources over HTTPS only. `api.github.com` is optional. It supplies PR review status and auto mode's repository visibility check for `github.com` repositories, and when it is blocked Claude Code runs without those checks.

```bash
export CLAUDE_CODE_PLUGIN_PREFER_HTTPS=1
```